**Q: I've got a Claude Code mod that launches background shell jobs and schedules through `$.tool.call`. What does a refusal look like, and which tools are we talking about?**

Three `$.tool.call` cases share one refusal shape: Bash with `run_in_background: true`, Monitor, and CronCreate. A refused call resolves with a `deny` field:

```javascript
{ deny: '<tool> was not run: it starts background work, a schedule or a goal, and <reason>' }
```

`<tool>` is the tool's name, and `<reason>` is why the call was refused. When the user has stopped a running turn, the reason is `the session was stopped and nobody has sent input since`, and it applies until their next input. Since the promise resolves, read `deny` on the result, then keep the arguments and retry from a `turn.complete` hook. Claude Code v2.1.304 or later is required for this interruption handling.